**Restricting a Bedrock role when AWS has no group condition key**

An admin who wants only certain people to use the Claude for M365 Bedrock role cannot write a group rule in the trust policy, since AWS offers no group-membership condition key for an OIDC identity provider. The restriction is made in Microsoft Entra ID, where tokens are issued, by requiring assignment on the enterprise application that the trust policy names, after which only assigned users receive tokens for it. This does not separate teams from one another: a user holding a token satisfies every role whose trust policy names that same application.